Claude Academy is Anthropic's home for learning. It offers structured courses and tutorials on AI and on Claude, and it costs nothing to use. The catalog is open to anyone: a visitor can browse it without signing in at all. Signing in with a free Claude account becomes relevant only when a learner wants to save progress or earn completion badges.